A task can run every agent in a chain and still not count as covering it. Grading only the wording falls short, as does grading only the first agent's work, and a currently failing task counts only once its cause of failure is recorded. Coverage requires grading the final result (the system change, or the needed fact when the chain is read-only) and every id, date or amount that one agent found and the next needed, identified from a production trace. Anthropic's single-agent-loop-kit skill applies this test to all chains of two or more agents.